### Checklist for handling outside text with async tools

"Approvals are already enforced in our code. Beyond that, which habits reduce prompt injection for a Claude Messages API agent whose slow tools answer `status: "running"` and report later? And do they make it safe?"

Three practices help with async tools:

1. Treat all tool output as untrusted, and keep it inside `tool_result` blocks.
2. State where third-party text came from, in a note that your code adds to the result.
3. Escape angle brackets in third-party text, replacing `<` with `&lt;` and `>` with `&gt;`. Skip this for text that Claude must see exactly, such as source code that it edits.

They lower the risk but don't remove it, so keep your code checks on deploys, refunds and payments as the main safeguard.